**Telling UTC from local time in a Zoom timestamp**

Whether a Zoom API timestamp means UTC or local time depends on its last character. A trailing Z, as in `2025-03-15T10:00:00Z`, marks UTC. Without it, a value like `2025-03-15T10:00:00` is local time and relies on the `timezone` field. These are the two ISO 8601 variants, `yyyy-MM-ddTHH:mm:ssZ` and `yyyy-MM-ddTHH:mm:ss`. The local variant does not work everywhere: certain Zoom Report APIs take UTC only, and each endpoint's reference should be consulted for what it accepts. This convention is described in the API Architecture guide of the partner-built Zoom plugin's rest-api skill in anthropics/knowledge-work-plugins.